**Where on disk does the litigation-legal plugin keep matter data?**

Everything sits under `~/.claude/plugins/config/claude-for-legal/litigation-legal/`. At the top level is `CLAUDE.md`, the practice-level profile. Beside it is a `matters/` folder containing one folder per matter, named by the matter's slug, plus an `_archived/` folder. In outline:

```
~/.claude/plugins/config/claude-for-legal/litigation-legal/
├── CLAUDE.md
└── matters/
    ├── <slug>/
    └── _archived/
        └── <slug>/
```

Folders under `_archived/` hold closed matters, which can still be read but are not active. This layout is defined by the `matter-workspace` skill of the litigation-legal plugin in Anthropic's anthropics/claude-for-legal repository.